On the request form for a film festival's staff tools, a dropdown asks which kind of Claude seat a new coordinator should get. The developer intends to forward that choice when inviting the person, and assumes a full organization will simply buy one more.

Neither assumption holds for Claude Enterprise (claude.ai). The Admin API's create-invite endpoint, `POST /v1/organizations/invites`, accepts no seat or tier parameter. On plans that draw members from a finite pool of purchased seats, the seat is picked automatically from the lowest tier that has availability, so the dropdown has nothing to feed.

If every seat is taken, the call fails with a 400 error and purchases nothing. The form should catch that response and tell the requester. A seat becomes free again when a pending invite is withdrawn or expires, or when a member is removed.